**I've always generated an API key for local scripts. Same thing when I try the Anthropic Terraform provider in my shell?**

Sign in instead. At a terminal, the beta `anthropics/anthropic` provider authenticates to the Claude API through a login made with the `ant` command-line tool:

```bash
ant auth login
```

Pipelines use a Workload Identity Federation profile instead. An API key comes last: use one only if neither the login nor a federation profile works for you. If you do fall back to a key, leave it out of the provider block, since a saved plan would hold it. Also check for a leftover exported `ANTHROPIC_API_KEY` from those scripts. It silently overrides your login profile unless the provider block sets `profile`.